**Q: A customer wrote in saying they can't sign in, and it turns out a bug on our side is causing it. I assumed Anthropic's ticket-triage skill would file that under Account, since it's a login problem. Is that right?**

No. The ticket-triage skill, part of the customer-support plugin in Anthropic's knowledge-work-plugins GitHub repository, tells Claude to let root cause drive the category. A customer who can't log in because of a bug gets categorized as **Bug**, even though login trouble would otherwise suggest Account.

A related rule covers tickets that raise two things at once. When a customer reports both a bug and a feature request, the bug becomes the primary category. Each ticket gets one primary category and can optionally carry a secondary one.